A plugin marketplace with a large repository, or one fetched over a slow network connection, may need more than the 120000 milliseconds that Claude Code allows by default for a clone or a refresh. A bigger millisecond value gives the operation more time before it times out. The environment variable holding that value is `CLAUDE_CODE_PLUGIN_GIT_TIMEOUT_MS`, set here to ten minutes in `~/.claude/settings.json`:

```json
{
  "env": {
    "CLAUDE_CODE_PLUGIN_GIT_TIMEOUT_MS": "600000"
  }
}
```